**Q: `max_items = 0` on `anthropic_beta_external_storages` returns zero results, yes?**

No, it returns everything. In the Anthropic Terraform provider's `anthropic_beta_external_storages` data source, `max_items` is an optional Number that sets the maximum number of items to fetch. When it is 0, all items are fetched, and the same happens when you leave it unset.

To limit how many External Storage entries are fetched into `items`, give it a positive number:

```hcl
data "anthropic_beta_external_storages" "limited" {
  max_items = 5
}
```

That block fetches at most five items. Deleting the `max_items` line, or changing 5 to 0, makes it fetch all of them.